**How to write your own verification loop for Claude Code**

A verification loop is a cycle in which Claude checks its work and attempts to fix it. These steps follow the advice in Delba de Oliveira's article of July 22, 2026, "Building verification loops in Claude Code with skills".

1. **Notice the trigger.** In an existing project, the time has come when you make the same small corrections whenever Claude implements a new feature.

2. **Write the steps down.** List everything you find yourself doing each time. If the project is new and you need to figure out how it should behave, write the best-practices version in plain English, the way you would hand it to a new teammate on day one.

3. **Get a draft if you are stuck.** When the check is hard to articulate, ask Claude for best practices first and edit from there. Your version probably differs on a few specific points, and those differences are exactly what you want to capture.

4. **Include hard rules.** A check doesn't have to be qualitative. The article's example is "Reject any migration that drops a column without a backfill step". No generic linter will catch that deterministic rule, but a project-specific one will. Anything you keep enforcing by hand qualifies.

5. **Encode it as a skill.** A skill is the most common way to encode repetitive steps. The fastest way to create one is to install the skill-creator plugin and let Claude interview you:

```
/skill-creator Create a skill for verifying frontend changes end-to-end. Interview me about my workflow.
```